`cleanupPeriodDays` is the retention period that governs how long Claude Code keeps subagent transcripts. Its default is 30 days. Once the period has passed, Claude Code deletes the transcripts automatically, following its retention sweep rules. The transcripts in question are the `agent-{agentId}.jsonl` files stored in `~/.claude/projects/{project}/{sessionId}/subagents/`.